The Claude for Google Workspace add-on, which Anthropic announced as a public beta on all paid plans on October 6, 2026, presents Claude as a sidebar. When a user has a Google doc, sheet, or slide deck open, the add-on opens Claude next to that file. The same sidebar arrangement is used in Google Docs, Google Sheets, and Google Slides.